Listening on a port below 1024 is no reason to run Claude Code's self-hosted Agent Proxy as root, because the proxy doesn't need root. When it runs as a systemd service on a VM, one added line in the unit covers a low port. Run `sudo systemctl edit agent-proxy` and add `AmbientCapabilities=CAP_NET_BIND_SERVICE`. The listener's port itself is set in the `SELF_HOSTED_AGENT_PROXY_LISTEN_ADDR` environment variable.